A contracts manager inside a manufacturing company tries the command for separating clients and wonders whether something is broken when no folder appears. Nothing is. The `matter-workspace` skill in the commercial-legal plugin of Anthropic's claude-for-legal repository tells Claude first to read `~/.claude/plugins/config/claude-for-legal/commercial-legal/CLAUDE.md` and confirm that the `## Matter workspaces` section is populated. If `Enabled` is `✗`, the skill does not run. Claude is told not to error, since the disabled state is the expected one for an in-house practice with one client, where the plugin works from practice-level context automatically. The message it gives adds that anyone who actually works across multiple clients should re-run `/commercial-legal:cold-start-interview --redo` and select a private-practice setting. Otherwise, the manager does not need the command at all.